An analyst at a small manufacturer is preparing slides for a board meeting, and several market figures came from a conversation with Claude. A wrong number in front of the board would be costly, so he wonders how far to trust them.

For critical work, Anthropic advises cross-referencing an AI's answers with trusted sources. AI models, Claude included, sometimes hallucinate, which means they make something up, and the invented answer often looks exactly like a correct one. The analyst should be skeptical and double-check the specific numbers, dates and citations on each slide, since exact details are where hallucinations are most likely. If a figure sounds off, such as a growth rate that seems too high, he should ask Claude follow-up questions about it and then verify the result against a source he trusts.